An identity administrator at a shipping company has been asked a simple question by her manager: what exactly can people in one particular role do? She knows which organization and which role she means, but she wants the answer from a system call instead of from memory.

The Claude Compliance API has an endpoint for this, named List Compliance Role Permissions. It returns the permissions that a role grants within an organization. The request uses the GET method on this path:

```
GET /v1/compliance/organizations/{org_uuid}/roles/{role_id}/permissions
```

The path has two placeholders. She puts the organization's identifier in place of `org_uuid` and the role's identifier in place of `role_id`. The organization comes first, then `roles` and the role's identifier, and the path ends in `permissions`. For a second role, she changes `role_id` and repeats the call.